**Three compactions, one on the wrong model**

A turn's thinking is produced on Claude Sonnet 5.5, and the turn is kept through three compaction requests. If two ran on models with preserved thinking (models whose thinking blocks are bound to their conversation) and one did not, the kept thinking is no longer valid, because the condition covers every compaction since it was produced. Naming another supported model is allowed, and the summarizer always reads earlier thinking. This is on-demand compaction, the Claude API beta `compact-2026-09-04`, whose availability should be checked per platform.